**How do I add a system instruction in the middle of a conversation with Claude?**

*I'm new to the Messages API. Can I give Claude a system-level instruction after the chat has already started?*

Yes. On models that support mid-conversation system messages, such as Claude Opus 5.6, put a message whose role is `"system"` inside the `messages` array, at the spot where the instruction becomes relevant:

```json
{"role": "system", "content": "From now on, every suggestion must include explicit type annotations."}
```

The `content` value works as it does for `user` and `assistant` turns: send either a plain string or content blocks. The instruction takes effect at its position and carries on through the rest of the conversation. Appending it directly after the latest `user` turn, as the last item in `messages`, is a valid placement.